Crossing out steps on a pre-launch list, the engineer behind a restaurant menu translator removes the DNS task and the homepage task. Her employer is invoiced by Anthropic for API usage and buys no prepaid credits, so she wonders whether anything is left before restaurant groups can connect and pay for their own Claude usage.

One prerequisite stays. Her app uses Linked billing, in beta as part of Claude Platform OAuth, and invoiced billing removes three publishing requirements: proving a domain, having a homepage and meeting the rule for redirect URIs. Client authentication is not removed, and it has to be set up before she publishes.

With client authentication in place and the Admin role in her organization, she clicks **Publish app** in the Claude Console, then **Publish app** in the dialog box. No review follows, and the app is live.